# Do removed users drop out of Claude Enterprise exports?

Removing someone from a Claude Enterprise organization doesn't take their data out of the exports that the Primary Owner runs; it still appears there. This is relevant at the end of a migration to Claude Desktop on a third-party provider (Claude Desktop on 3P), when the organization captures its records one last time with two exports: an audit log export and an organization export, the latter being available to the Primary Owner alone.